**Issuing another key for an existing self-hosted environment**

When your own workers need a fresh environment key for polling a self-hosted Claude Managed Agents server, one command produces it. You get the key itself as output, while its ID and expiry date appear on standard error. The inputs are the environment's ID, the server's address (here a port-forwarded local one), and the server API key held in `ANTHROPIC_API_KEY`. The admin CLI in the release archive, `cma-server-admin`, does this through `mint-key`:

```bash
echo "$ANTHROPIC_API_KEY" | ./cma-server-admin mint-key \
  -base-url http://127.0.0.1:8400 -env <environment-id> -key-file -
```